A `manual` marketplace holds plugins whose route for new versions depends on who owns them. For an organization-owned plugin, a new version is uploaded through the Claude Plugins API. If that plugin is not pinned (fixed to a chosen served version), members can lose it after the upload because of content scanning. For a member-owned plugin in a `manual` marketplace, the Plugins API cannot upload at all, and the owner stores new versions in claude.ai.